**Both tools mention Bash, so which one runs where?**

*Code execution runs Bash. The bash tool runs shell commands. Duplicates?*

No. On the Claude API they differ in where the commands execute.

The code execution tool (`code_execution`) is a server tool. Python and Bash code runs in a sandboxed container on Anthropic's infrastructure, where Claude can analyze data and generate files, and you write no handler for it.

The bash tool (`bash`) is a client tool with a schema published by Anthropic. Claude responds with a `tool_use` block, your application executes the shell command in a persistent session that maintains state, and you send the output back as a `tool_result`.

Choose code execution to have Anthropic run the code, and the bash tool to have your application run it.